Viktor can see which policy sources each Claude Code session loaded, but not what the policy said. He added a logging variable to a repository's project settings, and nothing changed in his telemetry.

By default, the `claude_code.managed_settings_resolved` OpenTelemetry event (Claude Code v2.1.274 or later) reports the managed sources and the policy helper's state, without the settings themselves. Setting `OTEL_LOG_MANAGED_SETTINGS=1` adds two attributes: the redacted `managed_settings.settings` and the `managed_settings.resolved_sha256` digest.

Location matters. A value in project or local settings doesn't enable it, because a cloned repository can write those files. Viktor has to put it in the `env` block of managed settings, user settings, or `--settings`, or in the environment that launches Claude Code:

```bash
export OTEL_LOG_MANAGED_SETTINGS=1
claude
```